A crossword publisher's developer generates typed parsers for everything, and his parser for agent sign-in tokens throws on any field outside its definition. He also needs to know what the token's first segment should contain.

The token is a workload authorization grant, a JWT that Anthropic sends to identify an agent in Claude Managed Agents. The feature is in beta and available by request. A decoded header looks like this:

```json
{
  "alg": "ES256",
  "typ": "oauth-wag+jwt",
  "kid": "key-..."
}
```

The `kid` selects the issuer's signing key, and `typ` must be `oauth-wag+jwt`. The `alg` must equal that key's `alg`, currently `ES256`, and `none` or an HMAC algorithm is never acceptable. For the payload, the parser should be lenient: a verifier ignores any claims that it doesn't recognize rather than failing on them.